**A colleague told me Code Simplifier has only a few thousand installs. Is it really that small?**

Your colleague's figure is far too low. The listing for Code Simplifier in the Claude plugin marketplace on claude.com showed 346,763 installs. That number is the count displayed on the listing at one point in time, so the page may show a different total when you visit it. The plugin it refers to is the autonomous agent that simplifies and refines code for clarity, consistency and maintainability while preserving functionality.